**`skill_version` on `claude_skill_downloaded`**

In the Claude API's compliance activity feed (`GET /v1/compliance/activities`), `skill_version` is an optional field of the `claude_skill_downloaded` activity, which records a member explicitly downloading a skill's files to their device. The field gives the version of the skill that was downloaded. Its type is string or null, and it is unset when the skill is unversioned, so code that reads download records should not assume a value is present.